Months of session notes pile up in a companion app for tabletop role-playing groups. Its developer has written a crude function that decides which old notes get sent to Claude with each request, and she keeps patching it. She wonders whether Claude Platform has anything for handling the material that Claude works from.

The name to look for is context management, one of Claude's capabilities on Claude Platform. It appears in the Features overview, the place for browsing everything Claude can do, where it is listed together with tools, structured outputs and more. Before she patches the function again, she can open the Features overview, find context management and compare it with what her own code does. Features are best explored once the Messages API basics feel comfortable, namely multi-turn conversations, system prompts and stop reasons.